**Letting tests drive the code Claude writes**

You can have Claude Code keep refining a solution until a set of tests passes, provided the tests come first. Give it the files that relate to the feature, then request ideas for test cases with a clear instruction to hold off on all code. From its suggestions, pick just the ones relevant to the feature and have Claude implement them. Finally, ask for code that makes those tests pass. This four-step process is the test-driven development workflow.